# Worked example: reading one approved connector request

An administrator of a Claude Enterprise organization calls the List Connector Request Requesters endpoint (`GET /v1/organizations/connector_requests/{directory_connector_id}/requesters`) in the Claude API. It is part of the beta Connectors API, requires `anthropic-beta: ce-connectors-2026-09-16`, and is closed to Claude Platform (Claude Console) organizations and to organizations with HIPAA readiness enabled. One entry comes back like this, trimmed to the fields under discussion and with placeholder values:

```json
{
  "actor": {"email_address": "email_address", "name": "name", "type": "user_actor", "user_id": "user_id"},
  "created_at": "2019-12-27T18:11:19.117Z",
  "resolution_id": "resolution_id",
  "resolved_at": "2019-12-27T18:11:19.117Z",
  "resolved_by": {"email_address": "email_address", "name": "name", "type": "user_actor", "user_id": "user_id"},
  "status": "approved"
}
```

**Who asked, and when?** The requesting member is in `actor`, a `user_actor` object giving a user ID, a name and an email address. The moment of asking is `created_at`.

**What was the outcome?** `status` reads `approved`. A request starts as `pending` and becomes `approved` or `denied` once decided. This decided entry shows three more details: `resolution_id` identifies the decision (real values start with `rsln_`), `resolved_at` records its time, and `resolved_by` names the decider.

**Who decided?** Here a member of the organization did, so `resolved_by` has exactly the four keys that `actor` has. The field can instead describe the Admin API key that acted, identified by its ID, or be null.

**How are times written?** Both timestamps are RFC 3339 datetime strings. Had the request still been `pending`, `resolved_at` would be null.